The cold-start-interview skill in Anthropic's commercial-legal plugin (anthropics/claude-for-legal) sets a strict rule for probing integrations. It tells Claude to report ✓ only if an MCP (Model Context Protocol) tool call actually succeeded. Connectors that are configured but untested are marked ⚪, with a one-line how-to for confirming them. The skill forbids reporting ✓ based on `.mcp.json` declarations alone, saying this "misleads users into thinking something is wired up when it isn't."